Looking up a Zoom Phone call element by its ID means requesting `https://api.zoom.us/v2/phone/call_element/${callElementId}`, where the ID forms the last part of the path. After a status check, the response body is parsed as JSON and returned to the caller:

```javascript
const res = await fetch(`https://api.zoom.us/v2/phone/call_element/${callElementId}`, {
  headers: { Authorization: `Bearer ${accessToken}` },
});
if (!res.ok) throw new Error(`call_element failed: ${res.status}`);
return res.json();
```

In the Zoom plugin from Anthropic's knowledge-work-plugins repository, the Phone API Service Pattern example wraps this lookup in the JavaScript function `getCallElement(accessToken, callElementId)`.